Claude, Anthropic's conversational product, acts as a thinking partner for big ambitions. A person talks with it to work through a problem, to pressure-test a draft, or to make sense of a dataset. All three uses happen in conversation, which differs from Claude Cowork, where a person briefs Claude on a task, steps away, and returns to the results.